A developer who moves code from an earlier Claude model to Claude Sonnet 5.6 and starts receiving 400 errors should inspect the settings in the request. Sampling parameters, prefill, and forced tool use are among the settings that can trigger that status on `claude-sonnet-5-6`. Anthropic's coverage of these error-prone settings sits in the Claude Sonnet 5.6 migration guide, in the part titled "Request requirements."